**Q: Company GitHub org uses SAML. Its private repos aren't listed when I create a Claude project. Fix?**

Sign in to that organization with SSO on GitHub, then reconnect GitHub to Claude. Both actions are needed, in that order.

When a GitHub organization enforces SAML SSO (single sign-on), its private repositories stay hidden from Claude Projects until you've done this. They're missing in two places: the **New project** dialog and **Project settings > Environment**. The SSO step is separate from installing the Claude GitHub App, which must also be granted the repositories the project will use. Claude Projects are in public beta on Pro, Max, Ultra, Team, and Enterprise plans.